Step 2.1 of the datapack-builder skill, found in the investment-banking plugin of Anthropic's financial-services repository, is called "Normalize accounting presentation." It tells Claude to keep line item names consistent across all years, standardize revenue recognition treatment, and identify and document one-time charges. Claude is also told to create an "Adjusted EBITDA" reconciliation if one is needed and to note any accounting policy changes. The step opens Phase 2, the normalization phase of building a financial data pack.